# Decision guide: where should an MCP server keep application state?

Application state is whatever a Model Context Protocol (MCP) server must remember across tool calls: a shopping cart, a browser instance, a database transaction. SEP-2567 (created 2026-03-11, status Final) removes the protocol-level session that servers once used for it. These questions retrace the proposal's reasoning.

**Can the server know how long a session lasts?** It could not. The specification left the start and end of a session unstated because they depended on the host application. Deployed clients differed widely, and few scoped a session to a conversation.

**Who has to act on that uncertainty?** The server author, who chooses what to scope to the session. A Playwright server binding a browser to the session cannot tell whether the browser serves one user turn, one agent process, or one long-lived chat.

**Would the state survive?** Often not. A client that opens a session per tool call destroys it before the next call. A client with one session per app launch shares it across all conversations in the window and loses it on restart. Any client that does not resume loses it when the app restarts. In September 2025 the Playwright MCP server's author reported the first pattern: ChatGPT and Claude.ai closed the session after each tool call, and browser state was dropped.

**Could a multi-node deployment restore it?** Not with the reference TypeScript SDK as SEP-2567 described it, which offered no public API to rebuild a session on another node. A March 2026 issue reported that `StreamableHTTPServerTransport` held session state in private instance fields with no API for rehydration from external storage.

**What to use instead.** An explicit state handle, minted by the server and carried by the model:

```
create_basket()            → returns basket_id
add_item(basket_id, ...)
```